REVIEW.md in anthropics/terraform-provider-anthropic attaches conditions to its two allowed cases, an error moved from apply to plan and a break that comes with a state migration. If a condition is not met, or the pull request does not show that it holds, the reviewer files the usual blocking finding and names the condition. The usual finding for a break is reported at the highest severity: Important, fix before merge.